**`CLAUDE_CODE_ENABLE_XAA` (removed)**

`CLAUDE_CODE_ENABLE_XAA` enabled an experimental sign-in for MCP (Model Context Protocol) servers in Claude Code. Version 2.1.352 (December 17, 2026) removed it, along with `claude mcp xaa`, `--xaa`, `oauth.xaa` and `xaaIdp`. Servers that had relied on this sign-in moved to normal OAuth sign-in in `/mcp`.